`ant apply .` applies a whole project directory with the `ant` CLI (version 1.30.0 or later):

```bash
ant apply .
```

Consider a project with two agents, a skill, an environment, a memory store, and a deployment. This one command creates or updates those Claude API resources from their files. Afterward the lockfile, `claude-lock.json`, has an entry for every file in the project.